**`/mnt/session/outputs/` in Claude Managed Agents**

`/mnt/session/outputs/` is the directory where, by convention, a Claude Managed Agents agent writes its deliverables, meaning the finished files a session is meant to hand back. A client retrieves them through the Files API, scoping the request to the session with a query parameter:

```
?scope_id=<session_id>
```

Here `<session_id>` stands for the ID of the session that produced the files.